A wiki table kept by Bashir, a machine learning lead, translates one model's name into the spelling that each cloud vendor expects. His engineers still paste the wrong one, and he wants them to deal with a single name.

The Claude apps gateway holds that translation in the `models` list of `gateway.yaml`, its admin-curated model list. Each entry has an `id`, a `label` and an `upstream_model` map giving the ID for each upstream, meaning each provider where inference goes. For Claude Opus 4.8:

```yaml
models:
  - id: claude-opus-4-8
    label: Claude Opus 4.8
    upstream_model:
      anthropic: claude-opus-4-8
      bedrock: us.anthropic.claude-opus-4-8
      mantle: anthropic.claude-opus-4-8
      anthropicAws: claude-opus-4-8
      vertex: claude-opus-4-8
      foundry: <your-opus-deployment-name>
```

The plain `claude-opus-4-8` works on `anthropic`, `anthropicAws` and `vertex`, while `bedrock` and `mantle` add prefixes. On `foundry` the value is Bashir's own deployment name. He keeps only the lines for upstreams he has configured.